Ahmed maintains an older internal app that is pinned to one release of its framework, and answers written for the newest release break his build. He also uses Supabase and wants documentation for that exact library, not something with a similar name.

The Context7 plugin in the Claude marketplace handles both needs through the wording of the prompt. Context7 is Upstash's MCP server for version-specific documentation and code examples drawn from source repositories. To target a particular version, Ahmed mentions that version in his prompt. To name an exact library, he writes its identifier into the prompt with phrasing like this:

```
use library /supabase/supabase for API and docs
```

Here `/supabase/supabase` specifies the Supabase library, so the documentation retrieved is for that library.